**`block.name` routes each tool call**

`block.name` selects the handler for every `tool_use` block in the main loop of Anthropic's Python orchestration mode example (Claude API, `claude-opus-5-6`), unless the response was cut off at `max_tokens`. `Workflow` goes to `run_workflow`, the subagent fan-out. `bash` goes to `handle_bash_block`, which executes model-written commands directly on your machine without a sandbox. Any other name produces an error. The outputs are collected as `tool_result` blocks and returned together in one user message.

```python
match block.name:
    case _ if response.stop_reason == "max_tokens":
        output, is_error = "cut off at max_tokens, so not run", True
    case "Workflow":
        output, is_error = run_workflow(
            self.model, block.input.get("subtasks", [])
        )
    case "bash":
        output, is_error = handle_bash_block(block)
    case _:
        output, is_error = f"unknown tool: {block.name}", True
```